Someone who wants skills or memory stores for a Claude Managed Agents session in an NVIDIA OpenShell sandbox will not find either one set up in the demo. The recommended route for skills is putting their files into the image when it is built. Memory is handled by a different example in the `anthropics/claude-quickstarts` repository: the OpenShell quickstart points to its neighbouring `docker-memory` quickstart for that.